**Q: I've administered Linux boxes for years and prefer my distro's package manager to piping a script into bash. Is that an option for Claude Code?**

Yes. Claude Code can also be installed with the apt, dnf, or apk package managers on Debian, Fedora, RHEL, and Alpine. This route is an alternative to the native install, which remains the recommended method and on Linux uses `curl -fsSL https://claude.ai/install.sh | bash`.

Whichever way you install, confirm that it worked by running:

```bash
claude --version
```

The command should print a version number followed by `(Claude Code)`.